A release manager, Bertrand, shows a checklist in a Claude Code pane. It is written with headings and bullets, and he had started splitting it by hand into dozens of styled text pieces.

Mods have three elements for richer content, all available on every surface. `Markdown` formats text the way Claude's replies are formatted, `Code` draws a code block, and `Link` takes an `href` and an optional `label`. Unlike `Text`, `Markdown` receives its content in a `text` prop and not in `children`. It also needs a `key` whenever `onLinkPress` is passed. In a JavaScript `ui.render` hook:

```javascript
const { Box, Markdown, Link } = $.ui.resolve(e)
return Box({
  children: [
    Markdown({ text: '**Release**\n- Tag the build' }),
    Link({ href: 'http://localhost:3000', label: 'Preview' }),
  ],
})
```

In the Desktop app and VS Code, a `Link` draws as plain text unless its `href` meets certain rules, including an `https:` or `http://localhost` URL.